Switching the thinking display to one-line status messages is not a way to pay for less reasoning on the Claude Messages API. The full thinking tokens are charged, however little text reaches the screen while Claude thinks. The setting decides what a streamed thinking block shows. Its name is thinking titles, a beta feature selected with `thinking.display` set to `"titles"` plus the `thinking-display-titles-2026-12-01` beta header.